**Report and saved search tools in the NetSuite listing for Claude**

`ns_listAllReports` and `ns_runReport` are the report tools in the Claude marketplace's NetSuite listing, while `ns_listSavedSearches` and `ns_runSavedSearch` are its saved search tools. Both pairs follow the same naming shape: one tool begins with list and the other begins with run. The listing that includes them connects Claude to NetSuite data for analysis and insights.